Aiko's nightly job runs Claude Code with the `-p` flag to summarize support tickets, with nobody at the keyboard. On some nights the connection dropped partway through a reply and the job ended with an error, so she wrapped it in a shell loop that started over.

Claude Code 2.1.246 (August 25, 2026) improved non-interactive sessions for this case. Sessions run with `-p`, SDK sessions and cloud sessions began to automatically continue a response that was cut off mid-stream, instead of ending with an error. The change covered three causes: a server error, a lost connection and a stall. Aiko's `-p` job qualifies once the machine runs 2.1.246 or later, which she can check with `claude --version`. The improvement concerns responses interrupted mid-stream, so her script should still handle other kinds of failure.